**Q: I'm new to the ant CLI and noticed people adding `--web` when they connect to a Claude Managed Agents session. What does that flag actually do?**

Adding `--web` to `ant beta:sessions connect` opens the Console's session viewer, served locally:

```
ant beta:sessions connect --web
```

The underlying command arrived in version 1.32.0 of the ant CLI, per Anthropic's changelog of September 10, 2026. It follows a Claude Managed Agents session live from your terminal and lets you send messages and allow or deny tool calls that are waiting for a decision. The flag is for when you want the session viewer from the Console, which in this case is served locally.